# Timeline: The Last Three Parts of the privacy-legal Cold-Start Interview

The privacy-legal plugin, in Anthropic's claude-for-legal GitHub repository, includes a skill called cold-start-interview, which learns how a privacy team works and writes the result into a practice profile. It is started with:

```
/privacy-legal:cold-start-interview
```

Parts 3, 4 and 5 close the interview and run in this order.

**Part 3, "House style" (1-2 minutes).** This part covers two kinds of work: privacy impact assessments (PIAs) and data subject access requests (DSARs). On DSARs there are three questions. How many arrive, "one a month or a hundred"? Who handles them, the user or a support team with a runbook? Which systems does a request touch? The answers go to the `/dsar-response` skill, where the list of systems drives the locate step, the handler determines who gets the runbook, and the SLA drives deadline calculations.

**Part 4, "Seed documents" (3-4 minutes).** The longest of the three parts requests three documents that show how the team actually works. They are the current public privacy policy, the standard data processing agreement (DPA) template that the team pushes on customers or vendors, and one PIA the user is happy with.

**Part 5, "Outputs and policy document location" (1 minute).** The final minute is about where things are kept. The user is asked where completed PIAs, DPA reviews and triage results are saved, and where the published privacy policy document lives. A last question asks whether output files follow a naming convention, such as `PIA_FeatureName_YYYY-MM-DD`, or are named ad hoc.